**Save changes and logo edits for invoiced organizations**

Clicking **Save changes** on a live Linked billing app is the whole edit process for an organization with invoiced billing, one that Anthropic invoices for its API usage. Logos work slightly differently: uploading or removing one saves the change at that moment. In both cases the Claude Console runs no domain check, asks for no confirmation, and starts no review. Linked billing is a beta feature of Claude Platform OAuth.